**How do I move an existing Claude Managed Agents agent off the old `coordinator` type? Can I do it piece by piece?**

Send the whole new `multiagent` block in a single `agents.update()` call. For Managed Agents (beta) outside Amazon Bedrock, the old fields map like this:

- The type becomes `multiagent_20261001`.
- The `agents` entries move to `subagents.predefined_agents`, in the same forms.
- An advisor entry becomes `advisor: {"type": "enabled", "model": ...}`.

Here is the start of the block in Python, before any advisor or `inline_agents` settings:

```python
multiagent={
    "type": "multiagent_20261001",
    "subagents": {"type": "enabled", "predefined_agents": [reviewer.id]},
    "workflows": {"type": "enabled"},
}
```

`workflows: {"type": "enabled"}` turns on dynamic workflows, which let the agent start background runs of many agents working in phases. If you enable them, put the `system` prompt line that says when to start a run in that same update.